An ebook conversion service sends Claude's commands to a shell, sleeps two seconds, and grabs whatever has printed. Slow conversions come back truncated, and quick ones waste time.

For the Claude API's bash tool (`bash_20250124`), where the application executes the commands Claude requests, the pattern is one long-lived bash process that runs every command. A pipe to a live process never reports end-of-file, so the code needs another signal that output is complete. A sentinel provides it: a unique line echoed after each command. In Python, with `self.process` as the bash subprocess:

```python
def execute_command(self, command):
    sentinel = f"__CLAUDE_BASH_DONE_{uuid.uuid4().hex}__"
    self.process.stdin.write(f"{command}\necho {sentinel}\n")
    self.process.stdin.flush()

    output = []
    for line in self.process.stdout:
        if sentinel in line:
            break
        output.append(line)
    return "".join(output)
```

Reading stops when the sentinel appears. A command that never finishes never prints it, so a timeout is still needed.